Defining who can do what in the Model Context Protocol (MCP) project is the job of governance. Turning those decisions into standard tools and workflows is a separate job, and it falls to the MCP Infrastructure Working Group. A request to set governance policy, assign a role, alter an approval requirement, or write a voting rule, moderation policy or communications policy is out of scope for that group.